A 2xx HTTP status code is how an endpoint acknowledges a Claude Managed Agents webhook delivery, the signed HTTPS POST that Anthropic sends when a resource such as a session changes state. Any code in the 2xx range works, so the handler is not tied to one particular value. A Python Flask route can finish with a 204 and an empty body:

```python
return "", 204
```